Luis is streaming a weather animation into a session from Linux. He wants a steady pace of about thirty pictures a second and a clean stop.

The virtual camera example in the Zoom plugin's Linux Video SDK guide handles both. Its `onStartSend` loops, passing the Y, U and V planes of a YUV420 frame to the stored sender and sleeping 33 milliseconds, for about 30 FPS:

```cpp
while (sending_) {
    // Load or generate YUV420 frame
    sender_->sendVideoFrame(yBuffer, uBuffer, vBuffer,
                           width, height, 0, rotation);
    std::this_thread::sleep_for(std::chrono::milliseconds(33));  // ~30 FPS
}
```

Two other Zoom Video SDK callbacks wind things down:

```cpp
void onStopSend() override {
    sending_ = false;
}
void onUninitialized() override { sender_ = nullptr; }
```

The example declares `bool sending_ = false;` and shows no line setting it to true, so Luis adds that himself.